A Zoom authorization code lives for 5 minutes and can be exchanged for an access token only once. When an app presents a code that has outlived those 5 minutes, or one that has been used before, the user has to re-authorize. The token lifecycle guide in the OAuth skill of the Zoom plugin, a partner-built plugin in Anthropic's knowledge-work-plugins repository on GitHub, identifies this failure as Zoom OAuth error 4733, whose error text is "Invalid authorization code".